"How much did each person spend on Claude Code last quarter?" A controller at a consulting firm puts this to the administrator, who isn't sure where to look, since the firm has an Enterprise plan and one subsidiary works through Microsoft Foundry.

The place to check differs between the two. On Teams and Enterprise plans, per-user usage and spend numbers come from the spend report, found in the organization's analytics settings. That covers the parent firm. When Claude Code runs through a cloud provider, the cloud's own cost tooling exposes the spend: AWS Cost Explorer, GCP Billing or Azure Cost Management. The subsidiary's spend therefore shows up in Azure Cost Management. To answer the controller, the administrator pulls the spend report for Enterprise members and consults Azure Cost Management for the Foundry side.